The PostHog connector for Claude has seven dashboard tools in its Claude marketplace listing. They are `dashboard-create`, `dashboard-get`, `dashboards-get-all`, `dashboard-update`, `dashboard-delete`, `dashboard-reorder-tiles` and `add-insight-to-dashboard`. In `dashboards-get-all` the noun is plural, and `add-insight-to-dashboard` is the only one of the seven whose name begins with a verb.